Dana's team built an agent that tidies up a company's shared calendar. Before a particular action runs, the agent is waiting for a yes or no, and Dana needs her review screen's buttons to send that answer.

The fitting event in Managed Agents (beta) on the Claude API is `user.tool_confirmation`, which approves or denies a pending tool execution. Its `result` is either `"allow"` or `"deny"`. Its `tool_use_id`, 1 to 128 characters long, is the id of the event being answered. That event is an `agent.tool_use`, `agent.mcp_tool_use` or `agent.custom_tool_use` whose `evaluated_permission` is `ask`.

Dana's approve button posts this body to `POST /v1/sessions/{session_id}/events`:

```json
{
  "events": [
    {
      "type": "user.tool_confirmation",
      "result": "allow",
      "tool_use_id": "<id of the tool-use event>"
    }
  ]
}
```

The field is named `tool_use_id` for all three kinds of tool-use event, including MCP and custom tools.